A wedding florist runs her week from her iPhone and types clipped notes into the Claude app, such as "book delivery thing" or "remind me re: peonies." Those notes leave out the day, the hour, and the venue. Claude for iOS can create calendar events, reminders, messages, and emails through the phone's apps on all Claude plans, and it gives the best results when a request is specific and includes relevant details like dates, times, and locations.

No special command format is needed, because Claude understands natural language. She can write conversationally: "Schedule a flower delivery at the Lakeside Inn next Saturday at 8 AM," or "Remind me to call the peony supplier tomorrow at 2 PM." Before an email to a client is sent or an event is saved, she should review the content.